Cache reads on Claude Sonnet 5.5, meaning prompt tokens served from the prompt cache, have had two prices: $0.20 USD per million tokens at launch and $0.10 USD per million tokens currently. For the benchmark runs of September 24, 2026, Anthropic chose the current rate and applied it to the token counts recorded in each run. These figures belong to Claude Sonnet 5.5 alone, since cache-read pricing on Claude Platform differs by model.